Tomasz is writing a typed wrapper and a test mock for the call that launches his company's agent-memory cleanup. He needs the success code and the complete set of keys that come back.

The call is Create a Dream, `POST /v1/dreams`, in the Claude API's Dreams API (beta, header `dreaming-2026-04-21`). On success it returns HTTP 200 with a JSON dream object. Its fields are `id`, `archived_at`, `created_at`, `ended_at`, `error`, `inputs`, `instructions`, `model`, `output_behavior`, `outputs`, `session_id`, `status`, `type`, and `usage`, with `type` always `"dream"`. His mock should set `status` to `pending` and leave `outputs` empty, as a fresh dream does. Five fields can be `null`: `archived_at`, `ended_at`, `error`, `instructions`, and `session_id`. The `model` field is an object even when the request sent only an ID. These shapes may change during the research preview.